Getting Claude to handle attached Office files and very large PDFs again in Claude Desktop's Chat, under Claude for Government, begins with an app update. On Windows, three device checks apply: an install from the `.msix` package, the latest Windows update, and compliance with the Cowork virtualization requirements. The user's settings matter too. **Shell commands** and **Advanced file analysis in Chat** must both be on, and **Claude Desktop home** must not be **Chat only**. A tenant administrator or organization owner verifies these by finding the user in **Compare config across levels**.